# How to answer Claude's clarifying questions in a TypeScript terminal app

With the Claude Agent SDK for TypeScript, Claude asks clarifying questions by calling the `AskUserQuestion` tool. Your program receives the call through `canUseTool`, a callback in the `query()` options. The steps below build the app up.

1. Import `query` and the `PermissionResult` type from `@anthropic-ai/claude-agent-sdk`, plus `readline/promises` for terminal input.
2. Write a handler that loops over `input.questions`. Each entry carries `header`, `question`, `options` (each with `label` and `description`) and `multiSelect`. Save each answer in a `Record<string, string>` under the question's text.
3. Return `behavior: "allow"` with an `updatedInput` that holds the answers and the original `questions` array, which must be included.
4. Route on the tool name inside `canUseTool`, then print the final result from the message loop.

```typescript
import { query } from "@anthropic-ai/claude-agent-sdk";
import type { PermissionResult } from "@anthropic-ai/claude-agent-sdk";
import * as readline from "readline/promises";

async function handleAskUserQuestion(input: any): Promise<PermissionResult> {
  const answers: Record<string, string> = {};
  for (const q of input.questions) {
    console.log(`\n${q.header}: ${q.question}`);
    q.options.forEach((opt: any) => console.log(`  ${opt.label} - ${opt.description}`));
    const rl = readline.createInterface({ input: process.stdin, output: process.stdout });
    answers[q.question] = (await rl.question("Your choice: ")).trim();
    rl.close();
  }
  return { behavior: "allow", updatedInput: { questions: input.questions, answers } };
}

async function main() {
  for await (const message of query({
    prompt: "Help me decide on the tech stack for a new mobile app",
    options: {
      canUseTool: async (toolName, input) => {
        if (toolName === "AskUserQuestion") {
          return handleAskUserQuestion(input);
        }
        return { behavior: "allow", updatedInput: input };
      }
    }
  })) {
    if ("result" in message) console.log(message.result);
  }
}

main();
```

This short handler stores whatever the user types, so the user enters an option's label or an answer of their own. The last line of the callback approves every other tool request that reaches it. That shortcut is for demonstration only, and a real app would put those approval requests in front of the user. Save the file as `ask.ts` and run `npx tsx ask.ts`.